The SVG Logo & Icon Maker plugin for Claude accepts two starting points. Claude can draw the logo, icon, badge or label itself as SVG, or it can take an SVG that the user already has. According to the plugin's marketplace listing on claude.com, Claude then exports the graphic at the size the user needs and gives the user the SVG code to change later.